`data` is the array that carries the members in an Admin API list-members response for a Claude Enterprise organization. Each object in it has `type` (`"user"`), `id`, `email`, `name`, `role` and `added_at`. Three fields sit beside the array at the top level: `has_more`, `first_id` and `last_id`.

```json
{
  "data": [
    {
      "type": "user",
      "id": "user_01AbCdEfGhIjKlMnOpQrSt",
      "email": "jane@example.com",
      "name": "Jane Smith",
      "role": "user",
      "added_at": "2026-06-12T09:14:03Z"
    }
  ],
  "has_more": false,
  "first_id": "user_01AbCdEfGhIjKlMnOpQrSt",
  "last_id": "user_01AbCdEfGhIjKlMnOpQrSt"
}
```